**Showing a tally at the top of an automated code check**

Priya runs a small agent, built on the TypeScript Agent SDK, that inspects pull requests for her team. Her dashboard currently gets its headline number by counting bullet points in Claude's prose with a regular expression, and the count breaks whenever the wording shifts.

The `ReportFindings` tool returns that number as data. Its output type, `ReportFindingsOutput`, has `count`, the number of findings reported; an optional `level`, which repeats the value Claude passed (`"low"`, `"medium"`, `"high"`, `"xhigh"` or `"max"`); and `findings`, the array echoed back for the result body.

```typescript
function headline(out: ReportFindingsOutput): string {
  const level = out.level ?? "not given";
  return `${out.count} findings (level: ${level})`;
}
```

`ReportFindings` needs Claude Code v2.1.196 or later. Because the SDK's patch number tracks the Claude Code version it bundles, Priya needs Agent SDK v0.3.196 or newer.